**Which request fields must a CMEK organization drop for Claude Fable 5.2?**

*We use customer-managed encryption keys. On Claude Opus 5 our invoice parser leans on schema-enforced responses, and I want to know what survives the upgrade.*

Two settings have to go: `strict: true` on your tools, which is strict tool use, and `output_config.format`, which is JSON outputs. Together they make up structured outputs. In an organization with customer-managed encryption keys (CMEK), Claude Opus 5 supports that feature and Claude Fable 5.2 does not.

Strip both from each request you move to `claude-fable-5-2`, and take over the checking yourself. Your parser should validate the model's output in code, and any tool handler should validate the tool input it receives before acting on it.